# What an empty result means on a Claude Enterprise MCP tunnel

Several tunnel checks can come back with something missing, and each absence has a different meaning. The logs involved belong to `tunnel-client`, which connects to Anthropic, and `mcp-proxy`, which forwards requests to your MCP server. (For research preview tunnels, all of this assumes release 3.0.0 or later.)

**The `relay authenticated` search prints nothing in the first seconds.** Repeat it before drawing a conclusion.

**The repeated search has no such line either.** Now the case "The tunnel client never connects" applies.

**The lines are there, but one route name is missing.** Add that route. Two other connection results are not absences but belong to the same check: a Helm pod that stays below `2/2` is handled as a rollout that doesn't finish, and an `at capacity` line as a tunnel at capacity, unless it is an older line from a Helm pod showing `2/2`.

**A test tool call left no `request completed` line.** You have to find where the request failed. The same is true when the call's line holds a status other than `200` or `202`. A `401` logged before sign-in is normal and doesn't count.

The search starts at the tunnel client's connection to Anthropic. Helm users check that each pod is Ready, which needs at least one connection. Docker Compose users run the `doctor` command and follow the case matching its result, a passing result included.

**Both logs are silent about the request.** Go to "Adding the connector fails, or no tools appear", and work through three checks there: organization, certificate and route.